A contributor with a question about the agent skills included with Claude for Teachers should open a discussion on GitHub. Bug reports take a different route and are filed as GitHub issues. The guidance to use a discussion for questions is given in the contributing guide, CONTRIBUTING.md, of the repository anthropics/k12-teacher-skills.